How long does an uploaded file last on Claude Platform? Using it in a message does not end its life. It persists until a delete call removes it or, if the uploader set an optional expiry, until that time arrives. A developer who wants a file to remain available simply sets no expiry and does not delete it. This is the lifetime rule for files stored through the Files API and referenced from Messages API requests.